**Client config: timeout and retries**

The client configuration of a Claude SDK includes a timeout and retry settings. They belong among the levers that bound an application's slowest tasks, the ones at p99 that typical-task optimizations leave unbounded. Using the lever means comparing the configured values with the application's latency target and confirming which errors the SDK retries, so that waiting and retrying fit inside the time the application intends to allow.